# How to Build the Shared Eval Set With the Single Agent Loop Kit

Anthropic's single-agent-loop-kit compares agent designs on one shared end-to-end eval set, and ten good tasks is enough to start. When existing evals fall short, the skill's Baseline step has Claude build the set with the person in this order.

1. **Ask first.** Before writing any task or runner, say what is missing, request two things in one message, and wait. One is a way to run the system on a test request without touching production: the entry point, plus test accounts, a sandbox or stand-ins for anything that reads or writes real customer data. The other is ten to twenty real transcripts, tickets or logged requests, or failing that, the most common requests for each subagent.
2. **Record the answers** in `PLAN.md`, including what makes the entry point safe and who said so, because a later session needs them.
3. **Hand off to `/claude-api build-eval`.** Describe what exists so it adapts and extends that work. Ask for coverage of each subagent roughly in proportion to its traffic, multi-turn tasks if the product is conversational, and a task for each subagent chain that the inventory lists (`chains_with`) and the coupling map shows in production, where shared context matters most.
4. **Rewrite real requests.** Real transcripts are the best source of tasks, and replayable recorded production events are the best source of realistic state. Move each request onto test accounts and records first. Real names, order numbers and addresses stay out of task files and traces.
5. **Get agreement.** Draft what done means per task, show one line per task with what it grades, and wait for corrections. A wrong expected outcome scores every later change against the wrong answer. The agreed set becomes the main metric in `PLAN.md`.